A software engineer who has just left a job wonders whether AI has changed what starting a company actually involves, or only the tools. The chapter "Same job, new rules" in Anthropic's guide "The Founder's Playbook: Building an AI-Native Startup" takes up that question. Its argument is that the founder's job in the AI era is the same as before: find a real problem, build something that solves it, and scale it into a company that matters. What differs, in Anthropic's view, is the path. The guide divides that path into four stages, called Idea, MVP, Launch and Scale, and says that across all four AI compresses quarters into weeks. For the engineer, the goal is familiar and the pace is much faster.